**Q: My connector opens links to our website, and I'd hate for people to have to click through a confirmation every single time. Can that be avoided?**

Yes. When you submit the connector to Claude's Connectors Directory, provide your allowed link URIs, the list of link targets your server will request through the `ui/open-link` capability. Claude uses the list to suppress the **Open external link** confirmation prompt for destinations you've declared.

The list is optional. Without it, users confirm each web link, and undeclared web destinations still open after confirmation. An entry is either an HTTPS origin such as `https://example.com`, with each subdomain listed separately, or a custom URI scheme such as `myapp:`, which Claude Desktop doesn't open. Your organization must own every entry, and entries you don't own are removed during review.